Two questions about a security posture result from the Claude Compliance API, when it was produced and which organization it covers, are each answered by a string field. The time at which every security control was evaluated appears as a `date-time` value in `evaluated_at`. The organization's UUID appears in `organization_id`. Both belong to the `SecurityPostureRetrieveResponse` object returned by `GET /v1/compliance/organizations/{organization_id}/security_posture`.